A data engineer at a weather service types "this isn't working" into Claude Code after a script crashes. What should he have sent?

Anthropic's guide "How to scale agentic coding across your engineering organization" uses that very phrase as an example of a vague description that doesn't give the AI enough information to help effectively. It recommends supplying these things:

- Complete error information: the full error message, the stack trace, and the specific action that triggered the issue. Terminal output or browser console errors can be copied directly into the session.
- The environment: operating system, language versions, framework details and relevant dependencies, which the AI needs to provide accurate solutions.
- Relevant file contents: the specific code, configuration or data related to the issue.

His second message would paste the terminal output, say which command he ran, list his versions, and include the script.